**Can I pass any of my Claude plugins to coworkers without emailing files around?**

Not any plugin, but your own, yes. When plugin sharing is on for your organization, you can share a plugin you uploaded or created in Customize. Plugins added from a marketplace can't be shared.

Go to Customize > Plugins, find the plugin, click the three-dot "..." menu next to it, and select "Share." On Team and Enterprise plans, enter names or emails to share with specific colleagues. On Enterprise plans only, you can pick a group your organization has already set up, which requires the Share with groups toggle. Click "Share" to finish. If the option doesn't appear, check with your organization owner.